The organization's default Workspace is missing from the results when the Claude API's List Workspaces endpoint is called with no options. This is the expected behavior of `GET /v1/organizations/workspaces`. A script that needs the default Workspace next to the others has to request it explicitly by setting the boolean query parameter `include_default` to true, overriding its default value of false.